**Where a severity threshold belongs in automated review**

Suppose a team wants engineers to see only serious bugs and writes "only report high-severity issues" into its review prompt. With Claude Opus 5, that line might be taken literally, and the model could return fewer findings. The phrase "be conservative" carries the same risk. A better arrangement moves the threshold out of the reviewing prompt: request a complete report from Claude Opus 5, then trim it with a distinct filtering pass afterward.